**Equality checks that miss by one character**

Two strings that look the same in a log can still differ when one ends in `\n`, as Python shows:

```python
"approve\n" == "approve"   # False
```

This matters for tool handlers moving from Claude Haiku 3 or Claude Haiku 3.5 to Claude Haiku 5.5 on the Claude API. Exact matches on the string arguments of a tool call need to tolerate a final newline, because models from Claude 4.5 onward keep trailing newlines in tool call string parameters.